**A successful save doesn't prove Anthropic can write to your bucket**

Saving a workspace's storage choice can go through while Anthropic has no ability to write to the chosen Amazon S3 bucket. In Enterprise Frontier Safeguards (EFS), a beta feature, this risk arises once you have removed the bucket's IAM roles, so hold off on picking that bucket until they exist again. The gap appears in two situations: on Claude Platform on AWS, and in setups whose roles have fixed names. In both, no check runs before the save for a formerly used bucket with the status **Draining**.